**Setup in the Claude Cookbook PDF summarization notebook**

The Claude Cookbook notebook on uploading PDFs to Claude via the API, published August 15, 2023, opens by preparing the Anthropic Python SDK. It installs the `anthropic` package, imports the `Anthropic` class, creates one client instance that the rest of the notebook reuses, and stores the model name `claude-sonnet-5-5` in a constant called `MODEL_NAME`.

```python
%pip install anthropic
```

```python
from anthropic import Anthropic
client = Anthropic()
MODEL_NAME = "claude-sonnet-5-5"
```